**Switching tool search from regex to BM25 in Go**

*We use the regex tool search tool with Claude and want to try the BM25 one. Is it only a struct rename, or can I drop the `Type` line too?*

Keep the line and change its value. Most Anthropic-defined tools in the Anthropic Go SDK work as an empty `{}`, but the tool-search params break that rule: their `Type` is a string enum that must be set, and each variant has its own constant.

```go
regex := anthropic.ToolSearchToolRegex20251119Param{
    Type: anthropic.ToolSearchToolRegex20251119TypeToolSearchToolRegex20251119,
}
bm25 := anthropic.ToolSearchToolBm25_20251119Param{
    Type: anthropic.ToolSearchToolBm25_20251119TypeToolSearchToolBm25_20251119,
}
```

Watch the underscore in the BM25 names, which the regex names lack. Whichever one you pick, wrap it in `ToolUnionParam` with the matching `Of*` field before adding it to `Tools`.